The MCP documentation at modelcontextprotocol.io/docs is the source of truth for building Model Context Protocol (MCP) servers, which appear in Claude as connectors. Developers can start from these resources:

- The open specification at modelcontextprotocol.io.
- The TypeScript SDK at github.com/modelcontextprotocol/typescript-sdk.
- The Python SDK at github.com/modelcontextprotocol/python-sdk.
- Cloudflare hosting support with OAuth.